The paging policy in the example ONCALL.md of Anthropic's oncall-kit is a table with the columns Signal, Page when, Sustain and Exempt when. In its fictional rows, checkout error rate pages at > 2% sustained > 5 min, but inside a posted deploy window it is logged and watched, paging anyway at > 5% or > 15 min. A card decline spike is posted to the existing thread instead of paged when the processor status feed already declares an incident. Webhook relay queue age is exempt during the nightly import window, 02:00–03:00 UTC.